**Q: I assumed MCP progress tokens were issued by the server, like session handles. What format do I need, and can I reuse one?**

The client picks the token, and the server doesn't issue it. In the Model Context Protocol (MCP) specification version 2026-07-28, a progress token is the value a client puts in `_meta.progressToken` to ask for progress updates, and the client may choose it by any means it likes.

Two rules are mandatory. The token MUST be a string or an integer, so `"abc123"` and `42` both qualify. It also MUST be unique across all active requests, which means two requests that are in flight at the same moment cannot share a token. The uniqueness rule is stated for active requests, so whatever scheme you use has to avoid collisions among those.